A customer may still be charged for Claude calls that were in progress at the moment its organization was disconnected from a platform, because those calls run to completion. New ones usually cease after roughly 10 seconds. On the platform's side, the app should state clearly what has happened and offer the option to relink. This is the behavior of unlinking in linked billing, a beta feature tied to Claude Console organizations.